**Federation rule versus client authentication**

The federation rule of an operator service account lets your back end call the Claude API as that service account. In Linked billing, a beta feature of Claude Platform, the operator is the non-human account that bills your linked customers. Its rule is separate from the OAuth app's client authentication, which has a different job: proving that a request to `auth.claude.com`, Anthropic's authorization server, comes from your app.